# Questions and Answers for Non-Lawyer Users of vendor-agreement-review

These answers describe the vendor-agreement-review skill in the commercial-legal plugin of Anthropic's claude-for-legal GitHub repository. A redline is a proposed edit to the other side's contract text.

**Can a non-lawyer send the redlines straight to the vendor?**
A gate stands in the way. Before redlines go out, the skill has Claude consult `## Who's using this` in the team's practice profile. When the Role there is Non-lawyer, Claude explains that sending redlines is a legal act, since the counterparty will take every edit as the team's negotiating position, and asks whether an attorney has reviewed them. Claude is told to go no further without an explicit yes.

**What happens when no attorney has looked yet?**
Claude generates a one-page brief to take to one. It identifies the counterparty and agreement type, sets out the specific redlines with the playbook position behind each, gives the fallbacks, and lists what to ask the attorney before the package leaves.

**Where can the user find a lawyer?**
The skill directs the user to a professional regulator for a referral service. It names the state bar in the US, the SRA or Bar Standards Board in England & Wales, and the Law Society in Scotland, Northern Ireland, Ireland, Canada or Australia, or the equivalent in the user's jurisdiction.

**Does the review only report problems?**
No. Step 4 also lists terms that beat the team's standard, because they can be traded if a concession is needed elsewhere.

**Does it notice clauses that are not there?**
Step 4's second list covers standard provisions that are missing entirely. According to the skill, the usual absences are force majeure, insurance requirements, assignment restrictions and, where the team wants them, audit rights.